A classifier that collects the model's verdict from a tool call is one example of an app where the answer arrives through a tool. On Claude Opus 5.6, that app should keep working when a Messages API response has no text in it. The model you're leaving makes no difference: whether it's Claude Sonnet 5.6 or Claude Opus 4.1, handling responses with no text is part of migrating any application built this way.